The finance lead at a growing nonprofit dislikes surprises on invoices. The organization pays for Claude Enterprise on consumption pricing, has a single administrator, and employs nobody dedicated to tracking technology spend. He wonders whether costs can stay predictable under those conditions, and whether newer tools have arrived that he has missed.

Anthropic's on-demand webinar "Scaling Claude with Cost Controls" covers both questions. Under the heading "Spend without surprises," it teaches three commitments for keeping consumption pricing predictable with one admin and no finops function, which matches his staffing. Under "Catch the newest features," it covers what had just shipped for cost management and what was coming next at the time of the session, straight from the product team. He can watch the 45-minute session with the administrator to hear the three commitments and the feature news.